With Resumable Messages enabled on a Claude Messages API request, a `pause_turn` response is continued using its resumption token. Resumable Messages are in beta and let one turn span several requests. The `pause_turn` stop reason indicates that the server-side loop running server tools reached its iteration limit. Sending a continuation request that has Resumable Messages enabled but carries no token can produce a 400 error.